A managing director has a week to form a view on a possible acquisition. He wants his opinion to rest on what his own firm already knows, and he also owes the committee a written report, a slide deck and a financial model.

Hebbia's entry in the Claude marketplace addresses both needs. According to that listing, the Hebbia MCP server, which connects Hebbia to Claude, lets users "tap into your firm's knowledge to make better decisions on deals and investments". The listing also says the server lets users run financial workflows that begin with research and extend to building reports, slides and financial models. Those three outputs match the director's three deliverables. To set it up, he goes to Hebbia's marketplace page on claude.com and selects "Add to Claude".